**Q: Can I watch a Managed Agents session's replies live in my terminal while I send it messages?**

Yes. The preview `ant` CLI has the command `ant beta:sessions:events stream`, which live-tails a session's responses as an SSE (server-sent events) stream of events. The Code with Claude 2026 workshop "Agents that remember" runs it in a second terminal and keeps the first terminal for sending messages:

```bash
ant beta:sessions:events stream --session-id "$SES_A" --max-items -1 --format pretty
```

Here `$SES_A` is a shell variable holding the ID of the session to follow, captured when the session was created. The workshop uses the same flags, `--max-items -1` and `--format pretty`, when it streams its second session, and changes only the session ID.